The cost-concentration chart in Anthropic's Claude Platform cost guide does not draw on the 200-problem test, which Anthropic ran 3 times per configuration from August 1 to 2, 2026. Its data came from a separate, later test of 20 problems, each run 3 times, on August 3 to 4, 2026. Both tests used the same web-research benchmark, WideSearch.